Creation time decides whether one of the two credentials for Access Transparency events will work. Those events, which log human access by Anthropic employees, are read from the Compliance API Activity Feed. A Compliance Access Key is one way in. The other kind of key has to be newer than the moment the organization turned on the Compliance API, since an older one is unable to read the feed. That order-sensitive credential is the Admin API key.